`tool_removal`, a block available under the Claude API beta `mid-conversation-tool-changes-2026-07-01`, tells Claude that a tool has been withdrawn. It travels inside a `role: "system"` message appended after a user message. The tool's definition remains in `tools`, because on models with preserved thinking (Claude Fable 5.2, Claude Mythos 5.2, Claude Fable 5.1, Claude Mythos 5.1, Opus 5.5+, Sonnet 5.5+ and Claude Haiku 5.5) each `thinking` block's `signature` records the tool set and is checked whenever the block is replayed. Should the model still call the withdrawn tool, the application answers with an ordinary "not available" error.